**Questions a security lead might ask about Claude Code**

**Someone on my team found a vulnerability in Claude Code. Where does it go?**
It goes to Anthropic's HackerOne program, with detailed reproduction steps included. Keep it private, and give Anthropic time to address the issue before disclosing it publicly.

**What helps us find vulnerabilities in our own code changes?**
There are two features. The `/security-review` command performs a security pass on demand over the changes on the current branch. The Security guidance plugin works within the session, having Claude review and fix vulnerabilities in the code changes it has made.

**Has Anthropic audited the MCP servers we might connect?**
No. Anthropic neither security-audits nor manages any Model Context Protocol (MCP) server. It does check connectors against its listing criteria before they are added to the Anthropic Directory at https://claude.ai/directory, but that review is not a security audit. Anthropic encourages using servers you write yourself or servers from providers you trust.

**How do we see how Claude Code is being used?**
Monitor usage through OpenTelemetry metrics.

**Can we notice or stop a settings change in the middle of a session?**
Yes. `ConfigChange` hooks can audit settings changes during sessions and can block them.

**How do we keep configuration consistent across developers?**
Enforce organizational standards with managed settings and share approved permission configurations through version control. Team members should also be trained on security best practices.